A game developer receives an approval message on his phone for a tool call with a huge list of level coordinates. Where he expected the numbers, one argument reads `(value unserializable)`, while the others look normal.

His chat bridge is a Claude Code channel, an MCP server that relays tool-approval prompts, and the text comes from the request's `input_preview` field, which shows the tool's arguments keyed per top-level field. Claude Code v2.1.234 or later relays the marker `(value unserializable)` in place of a field value it can't serialize safely, such as a circular structure or an extremely large array. His server still receives the field's key, and the preview's other fields are unchanged, so he can see which argument was replaced.

Channels are in research preview, and Team and Enterprise organizations must explicitly enable them.